"It never answers," reads the bug report on a print shop's paper-stock assistant. Asked whether an item will run out, the bot makes one request, shows that it wants a record and goes quiet.

Nothing is broken on the Claude API side. When claude-opus-5-6 with adaptive thinking (`thinking={"type": "adaptive", "display": "summarized"}`) decides to call a tool, the response ends with that tool call and holds no final answer. An illustrative printout:

```text
[thinking] I need the stock and sales for MUG-7 first.
[text] I'll start with the product record.
[tool_use] MUG-7
```

The program has to run the lookup, append the whole response to `messages`, add the tool result and send again. It repeats this while `response.stop_reason` in the Python SDK is `"tool_use"`. The thinking block, which carries Claude's reasoning, comes first when it exists. Claude can skip it when the next step is obvious, so the code must work without one.